**Q: An advance notice in our regulatory digest had a "Pre-rule" line about pre-positioning. What is that line for?**

The reg-feed-watcher skill in Anthropic's claude-for-legal regulatory-legal plugin adds it to the digest entry of any ANPR (Advance Notice of Proposed Rulemaking) or RFI (Request for Information). The wording is:

```
Pre-rule. Comment deadline [date]. Route to `/regulatory-legal:policy-diff` only as a pre-positioning analysis (no compliance gap yet).
```

The line states the comment deadline and says explicitly that no compliance gap exists yet. It also primes the plugin's policy-diff skill to use its compressed pre-positioning branch instead of running a full gap-closure diff.